**Keeping the old computer use beta header on Claude Haiku 5.5**

*If I leave `computer-use-2025-01-24` and `computer_20250124` in place and change only the model ID, Haiku 5.5 should be backward compatible, right?*

It isn't. That tool and beta header are how Claude Haiku 4.5 does computer use, and a Messages API request to Claude Haiku 5.5 that declares `computer_20250124` comes back with a 400 error. Three changes are needed. Drop the `computer-use-2025-01-24` header. Swap the `tools` entry for the toolset:

```json
{"type": "computer_toolset_20260801"}
```

Finally, update your requests and your agent loop by following the migration from `computer_20251124`, which covers the remaining changes that the toolset requires. Editing the `tools` entry alone doesn't complete the move.